# Troubleshooting: a Claude API usage analytics request does not succeed

This entry covers `GET /v1/organizations/analytics/usage`, the beta Claude API endpoint that breaks an organization's token usage out by dimension, including usage not attributable to a seat user. Begin by confirming the credential: it must be an Admin API key or an API key with the `read:analytics` scope.

**Conditions that return a 400 error**

- The organization has HIPAA readiness enabled.
- A parent organization has child organizations, and all of them have HIPAA readiness enabled. When only some do, the report leaves those children out, which can explain a total that looks low.
- `group_by[]` contains a tag, meaning `tags.claude_project[<key>]` or `tags.claude_apps[<key>]`, and either the API key belongs to a parent organization or the organization can't use these tags.

**Date rules to check**

- `starting_at` must be present, timezone-aware RFC 3339, and no earlier than 2026-01-01T00:00:00Z. On the first page its UTC day may be at most 456 days before the current UTC day. It is inclusive.
- `ending_at`, which is exclusive, must be sent whenever `time_bucket_width` is. Otherwise it defaults to the earlier of now and 31 days after `starting_at`.
- The span cannot exceed 31 days. Grouping by `claude_project_id` or by a tag can lower that limit and can make `ending_at` required.

**Tag rules to check**

- The two tag kinds share a cap of 5, separate from the 5 ordinary dimensions. With `time_bucket_width` set to "1h" or "1m", only 1 tag is accepted.
- A tag cannot accompany `group_by[]=rbac_group_id` or the `rbac_group_ids[]` filter.
- Tag grouping has the same date-range limits as the `claude_project_id` row field.